At a drone-mapping company, a developer has written three instruction packs for Claude: a survey-report format for the backend team, conventions for the flight-log codebase, and her own shorthand for reviewing changes. She wants to know who will be able to use each one.

Packs like these are custom Agent Skills, and their sharing scope depends on the surface where they live.

| Surface | Placement | Scope |
|---|---|---|
| Claude API | Upload through `/v1/skills` endpoints | All workspace members |
| Claude Code | `.claude/skills/` | Project |
| Claude Code | `~/.claude/skills/` | Personal |

The report format fits a Claude API upload, where every member of the workspace can access it. The codebase conventions belong in the project's `.claude/skills/`, and her shorthand goes in `~/.claude/skills/`. Claude Code Skills can also be shared through Claude Code plugins.